Before an app can request a ZAK token, the credential that authenticates a bot as a Zoom user, it needs an OAuth access token. Step 1 in the Zoom plugin's bot authentication reference gets one by sending the body `grant_type=authorization_code&code={auth_code}&redirect_uri={redirect_uri}` along with the header `Authorization: Basic {BASE64(client_id:client_secret)}`. The request is a POST to Zoom's token endpoint, `https://zoom.us/oauth/token`.

```bash
curl -X POST "https://zoom.us/oauth/token" \
  -H "Authorization: Basic {BASE64(client_id:client_secret)}" \
  -d "grant_type=authorization_code&code={auth_code}&redirect_uri={redirect_uri}"
```